A team that wants to move from another messaging provider, examine the deliverability of its messages, or build webhooks will find all three tasks named in one plugin listing in the Claude marketplace. The description there ends with "build webhooks, analyze deliverability, and migrate from other messaging providers." That listing belongs to the Sent plugin, which sends and manages SMS, WhatsApp, and RCS messages with Sent.